Boris Cherny, creator of Claude Code at Anthropic, observed in the DoorDash Office Hours interview that retrying an idea has changed in value. Before LLMs (large language models), he said, taking the same idea and trying it over and over was "sort of dysfunctional," since one should be learning. Now a product that does not work on an old model might work when tried again in a couple of months with a newer model. He spoke generally of old and newer models and said that "sometimes it just works."